A simulation specialist reviewing a trial forecast looks for a chapter on random noise in the simulation and finds a single line in a table. He wonders whether something was cut by mistake.

The brevity follows the style guide of Anthropic's Clinical Trial Forecast skill, which builds a Monte Carlo simulation and writes a cited report around it. Four topics each get one sentence or a line in a table: powering at the expected effect (when conditional power is about 0.99), Monte Carlo error, the two-seed check and implementation housekeeping. The guide says they are never a subsection of their own unless they actually move the estimate. Its reasoning is that space should follow what is load-bearing for the forecast's uncertainty, not the model's mechanics. If one of these topics did shift the estimate, it could earn a subsection.